**Q: I switched conversations with `/resume` in my terminal while my phone was connected via Remote Control. The phone still shows the old title. Which conversation am I typing into?**

The one open in your terminal. After `/resume`, Claude Code doesn't send the connected device the new conversation's title or earlier history, but new messages in both directions belong to whichever conversation the terminal has open.

Pulling a cloud session into the terminal with `/teleport` is similar: the device gets none of its earlier history, and new messages go to and from the pulled conversation.

To work on the original conversation from your phone again, run `/resume` in the terminal and switch back.

One exception applies from v2.1.324: if the session has a share link, or Claude Code can't check for one, either command disconnects Remote Control instead.